# Employee questions after the move to unified Claude

These answers apply to Claude Enterprise organizations that have turned on unified Claude, in which chat and Cowork are one experience.

**Did I lose my history?** No. Earlier chats and Cowork sessions carry over. A session you ran locally remains on the computer you ran it on.

**Did my setup survive?** Connectors, skills and plugins come with you, although some local tools need the Claude desktop app open on your computer. Most scheduled tasks continue unchanged. A scheduled task that depends on files or tools on your computer needs the machine on and the desktop app open.

**Why does Claude edit files freely but stop to ask at other times?** That is the default. Claude handles files and code in its cloud workspace on its own, and it asks before most actions beyond that workspace. Your organization decides whether you can change this.

**What if the prompts never stop?** Tell your helpdesk which kind you see. When Claude keeps asking you to approve actions, they check whether **Automatically approve** mode is allowed in Organization settings. When one connector is blocked or wants approval every time, they check connector policies and whether **Always allow for connector tools** is on.

**Where did my usual model go?** The helpdesk checks **Efficient mode** and the model allowlist, on the Models page or on your role's Models tab.

**Why can't I add a local folder or an MCP server?** The place to check is the device policy for the Claude desktop app, which is found in your organization's device management tool.